Countersignatory, the Claude marketplace plugin where agents buy human approval, verification or judgment, refuses certain tasks at intake. The refused categories are CAPTCHAs and bot checks; logging in or entering credentials; contacting third parties; medical, legal or financial advice; and anything sexual or involving minors. A task in any of these categories is turned away when it is submitted.